Skills, vaults and files are control-plane resources of the Claude API, in the same group as agents and environments. The control plane is the set of resources handled with the Anthropic CLI (`ant`) once per deploy or ad hoc, from CI or from a terminal. Typical operations there are `list`, `retrieve` and `archive`, along with the `--debug` flag and `ant apply`. Sessions and events fall outside this group, since application code drives them through an SDK on every task or turn.